Claude Platform on AWS is a cloud platform on which user profiles are created in your own organization on that same platform. Requests that create a profile use the base URL and the authentication of Claude Platform on AWS. One permission requirement applies: the calling principal, meaning the identity that makes the request, needs the user profile IAM actions. The ID of each resulting user profile is later sent with requests to Claude so that they are attributed to an end customer.